Skills from a custom connector get an Anthropic scan before loading in Claude Code only under one condition: the organization is on Enterprise and leaves security scanning enabled. Under that condition, unscanned versions wait and failed versions are blocked. The control sits in **Organization settings**, on the **Policy** tab or page, named either **Plugin security scanning** or **Skill and plugin security scanning**. Certain organizations are exceptions, such as those with zero data retention or customer-managed encryption keys, where connector skills load unscanned once an Owner enables **Skills over MCP**.